Remote MCP, the connector between AI tools and Remote's global employment infrastructure, has four tools for expenses and contractor invoices in its Claude marketplace listing. The two for employee expenses are `list_employee_expenses` and `get_employee_expense_stats`. The two for contractor invoices are `list_contractor_invoices` and `get_contractor_invoice`. In each pair, one name begins with `list_` and the other with `get_`.